# Briefing: When a Non-Lawyer Runs an Infringement Triage

**Subject:** The non-lawyer gate in the `infringement-triage` skill of the ip-legal plugin, from Anthropic's claude-for-legal repository.

**Trigger.** Before any output is issued, the skill has Claude read `## Who's using this`. The gate applies when the role there is Non-lawyer.

**The warning.** The user is told that the output is a research triage and not legal advice. The named risks include Rule 11 sanctions for a baseless assertion, declaratory-judgment exposure for a threatening letter, treble damages on the patent side, and fee awards in unfair-competition cases. The memo itself reinforces this. Its factor table marks each direction as senior, accused or mixed, and is followed by "This skill does not conclude" and a note that attorney judgment is needed before acting.

**The attorney brief.** Alongside the triage, the user receives a one-page summary covering the right at issue, the posture, the facts and evidence, the factors surfaced, the defenses flagged, and three questions to ask the attorney.

**Finding counsel.** The starting point is the professional regulator's referral service. That is the state bar in the US, the SRA or Bar Standards Board in England and Wales, and the Law Society in Scotland, Northern Ireland, Ireland, Canada and Australia. For US patents, the attorney must be registered before the USPTO, and elsewhere the relevant patent office register applies. For trademarks, INTA maintains a worldwide directory of practitioners.

**Link to next steps.** The memo's recommendations also point toward counsel. They include a formal opinion or routing to the IP outside counsel named in the practice profile, and evidence preservation with a hold if a litigation clock is running.